A CI engineer is passing sandbox network policies from one tool to another, and the two disagree about how a port should be written. He needs a conversion step that won't silently pick the wrong value.

The openshell-policy reference in anthropics/claude-quickstarts handles this for NVIDIA OpenShell 0.1.2, where the project found the gateway emitting both `port` and `ports` on every endpoint and `openshell-prover`, OpenShell's policy solver, rejecting such rules. Its `src/agentpolicy/convert.py` emits one form only, and it refuses a rule whose two fields disagree. The step is an interim workaround. The project expects the gateway and prover to agree upstream in one of two ways: the gateway emits a single form, or the prover accepts `port` when it equals the single element of `ports`.